Resending an identical request is the right response to a 5xx, a network error, or a timeout while paging Anthropic's Compliance API, because failed calls consume no position and values from successfully returned pages keep working. Age matters in two places. One rejects the pass's tokens as expired 24 hours after its first page, forcing a restart with `page` omitted: the local session messages endpoint. The other honors an old `page` token but applies the current retention boundary and may skip sessions: the local session list. Complete a pass through either within 24 hours.